**Briefing: Anthropic's Financial Services Agent Templates**

On May 5, 2026, Anthropic published an entry in the Claude changelog titled "Ten ready-to-run agents for financial services." It announced ten agent templates for the finance sector, filed under the Plugins feature and the Finance department. Anthropic's stated purpose was to let firms start from a working agent for some of the most time-consuming work in financial services.

*What a template is.* In this announcement, a template is an agent that is ready to run. A firm begins with something that already works for a given job.

*What the work covers.* Anthropic gave three examples of the jobs that the templates take on:

- building pitchbooks, the presentation documents that a firm prepares when pitching for business;
- screening KYC (know your customer) files;
- closing the books at month-end.

Claude's plugin list shows the ten finance agents by name, and among them are Pitch builder, KYC screener and Month-end closer. These three are examples from the set of ten and do not make up the whole of it.

*Who signs off.* People at the firm remain responsible for the final step. In Anthropic's words, "Your team reviews and approves the work before it goes to a client or gets filed." That statement covers both destinations for an agent's output: material that is sent outward to a client, and material that is filed. In either case, review and approval by the firm's own team comes first.